# Troubleshooting Rejected MCP Requests and Schemas

These entries apply to Model Context Protocol (MCP) specification revision 2026-07-28. Two of the failures produce the same HTTP status, `400 Bad Request`, so read the JSON-RPC error code to tell them apart.

## Error `-32602` (Invalid params)

**Possible cause:** a required field is absent from the request's `_meta` metadata object. A server MUST reject such a request as malformed with this code, and with status 400 on HTTP.

**Fix:** include both required fields on every request. Sending them once per connection is not enough, because servers use them to learn the protocol version and capabilities without depending on earlier connection state.

```json
{
  "_meta": {
    "io.modelcontextprotocol/protocolVersion": "2026-07-28",
    "io.modelcontextprotocol/clientCapabilities": {}
  }
}
```

The first is a string and the second has type `ClientCapabilities`.

## Error `-32021` (`MissingRequiredClientCapabilityError`)

**Cause:** processing the request needs a capability that `io.modelcontextprotocol/clientCapabilities` does not list. A server MUST NOT rely on undeclared capabilities, so it MUST return this error, again with status 400 on HTTP.

**Fix:** read `data.requiredCapabilities` in the error, which names the missing capabilities. If the client supports them, declare them in the request's own `_meta` and send it again.

## An error saying a schema dialect is not supported

**Cause:** the schema's `$schema` field names a JSON Schema dialect (a version such as draft-07) that the receiving client or server does not handle. Returning an appropriate error is the required, graceful response to an unsupported dialect.

**Fix:** rewrite the schema for JSON Schema 2020-12, the default when `$schema` is omitted. Changing the label alone is not enough. A schema MUST be valid according to its declared or default dialect, and clients and servers MUST validate it against that dialect.